When a conversation switches models during a move to Claude Opus 5.6, continue to send the complete history, no matter which model you began on. Code that edits past turns needs review if it was built for Claude Opus 5.5, 5, 4.8, 4.7, 4.6, 4.5, 4.1, Claude Sonnet 5.5, or Claude Sonnet 5. Such code should leave prior turns as they were and return each thinking block in later Messages API requests.